**Claude went quiet after a thumbs-down**

While planning a product launch in a Slack thread, Leila disliked a tagline Claude suggested and selected the thumbs-down button under the reply. Her teammates kept posting in the thread, but Claude no longer joined in, though it was answering in other channels.

In Claude Tag, the Claude app in Slack, selecting the thumbs-down button under one of Claude's replies mutes the thread. Claude posts a notice that begins `:mute: Claude is muted in this thread`. That notice means the session behind the thread isn't stuck. There are two ways to bring Claude back: @-mention Claude in the thread, or send this there:

```
@Claude !unmute
```